A skeptical staff engineer at a media company hears colleagues praise Claude Code and asks whether it is anything more than fancy autocomplete. She wants a figure, not enthusiasm.

Kashyap Coimbatore Murali offers one in his guide "A quickstart to measuring the return on your Claude Code investment". He cites Anthropic's research on software development impact (https://www.anthropic.com/research/impact-software-development), according to which 79% of Claude Code conversations were automation tasks. The figure comes from Anthropic's research; the interpretation is Murali's. He reads it as evidence that teams are seeing real productivity gains that "go far beyond simple code completion", and he adds that models can automate more than they augment as they get better. For a team's own numbers, the guide goes on to set up telemetry with OpenTelemetry and Prometheus.